`add_tools()` and `remove_tools()` change the tool set of a running tool runner, the beta Claude SDK helper for the tool-use loop. They work on models that support mid-conversation system messages and tool changes. Both require a runner created with the `inline-tools-2026-09-15` beta, on a platform that accepts it. The names differ in these languages:

| SDK | Add | Remove |
|---|---|---|
| TypeScript, PHP | `addTools()` | `removeTools()` |
| Java | `addTool()` | `removeTool()` |
| C#, Go | `AddTools()` | `RemoveTools()` |